The agent behind a concert ticketing tool was created once during setup and points at the venue's MCP server. That server expects a login, and the developer is tempted to recreate the agent on every request with the secret tucked into its definition.

Claude Managed Agents handles this at session creation. The agent only declares the server's URL. Credentials for those URLs are stored in a vault, and a session attaches one or more vaults through the `vault_ids` list. With the Python SDK, given an existing `vault` that holds the credentials:

```python
session = client.beta.sessions.create(
    agent=agent.id,
    environment_id=environment.id,
    async_tools={"type": "enabled"},
    vault_ids=[vault.id],
)
```

Since `vault_ids` is a list, several vaults can be attached to one session. The stored `agent.id` is reused as it is, which keeps `agents.create` out of the request path where it does not belong.